Engineering managers at a drone manufacturer read a weekly recap built from session transcripts. The job behind it pulls transcripts through Claude's Compliance API and discards any session ID that answers 404, which leaves gaps in the recap.

Two session 404s concern availability, not deletion. Local sessions run on users' machines. While the local session endpoints are unavailable to the parent organization, every local session call, the list included, returns:

```text
Local sessions are not available.
```

The response does not depend on the session ID and can be temporary, so the job should keep its queued IDs.

Remote sessions run in the cloud. One in `pending` state is still being provisioned and has no transcript yet, so its messages endpoint returns 404 until the session starts. The job should hold that ID and request the messages again after the start.